**Questions and answers: special-purpose paths in the Claude API beta**

Some endpoints in the Claude API beta end in a word that names an action or a particular view, such as `run` or `stats`. Names in braces are placeholders for IDs.

*How is a deployment run right away?*
Send `POST /v1/deployments/{deployment_id}/run`. The reference calls this endpoint Run Deployment Now.

*What reverses a pause on a deployment?*
Pausing is `POST /v1/deployments/{deployment_id}/pause`, and the opposite call is `POST /v1/deployments/{deployment_id}/unpause`. The final path segment is `unpause`.

*Which call validates an MCP OAuth credential?*
Credentials are nested under vaults, so the path carries a vault ID and a credential ID: `POST /v1/vaults/{vault_id}/credentials/{credential_id}/mcp_oauth_validate`. The last segment is written in lowercase with underscores.

*Where do statistics on an environment's work queue come from?*
They come from `GET /v1/environments/{environment_id}/work/stats`, titled Get Queue Statistics. It uses `GET`, unlike the run, pause, unpause and validate calls, which all use `POST`.

*Does streaming a session thread's events use the same ending as streaming a session's events?*
No. A thread is streamed with `GET /v1/sessions/{session_id}/threads/{thread_id}/stream`, which ends in `/stream` straight after the thread ID. The session-level path ends in `/events/stream`.

*Is there an `events` path for threads at all?*
Yes, for listing. `GET /v1/sessions/{session_id}/threads/{thread_id}/events` lists the events of one thread.